More than 700 actions in GoHighLevel come with a single Claude marketplace plugin, by the claim of its listing. Those actions span contacts, conversations, deals and workflows, along with invoices, emails, social posts, AI agents and other areas. Together they are the full set of MakeBox tools for GoHighLevel, and the plugin that offers them alongside its calendar features is Appointment Booking for GoHighLevel.